When certain files should be watched for FileChanged events over the course of a Claude Code session, a SessionStart hook can declare them as the session begins. The hook gives their locations as absolute paths, collected in an array, and returns that array under the name `watchPaths` in its `hookSpecificOutput` JSON. The watch covers the session in which the hook ran. This script prints such output:

```bash
#!/bin/bash
echo '{"hookSpecificOutput": {"hookEventName": "SessionStart", "watchPaths": ["/Users/me/project/src/login.tsx"]}}'
```